Élodie, a set builder in Lyon, has a big, many-part stage model from Claude that crawls on her phone and sometimes won't load. She also writes in French and wonders why the controls aren't translated.

Both are current limitations of Claude 3D Builds, which is in beta on Pro, Max, and Ultra plans. Large designs can be slow or fail to open, and phones are especially affected. Since 3D Builds works best on the web or in Claude Desktop, she can try the model there.

As for language, the buttons and menus, such as "Measure" and "Share," are in English. The conversation doesn't have to be: Élodie can keep chatting with Claude in French, because other languages work in the chat.